# Change plan: rolling out an allow entry to several Claude Tag channels

**Change.** Add a domain entry that allows `status.example.com` to one Claude Tag Bundle, so Claude can reach that host from three channels. A domain entry allows or blocks Claude's network requests to the hosts it names. The work uses the Claude Tag API, a beta available only to Claude Enterprise organizations.

**Phase 1: survey.** Beyond the general Claude Tag API prerequisites, this phase needs an Enterprise Admin API key in `ANTHROPIC_API_KEY` with `read:claude_tag`. List the Bundle's entries by its `capp_` ID. Expect entries that nobody created through the API, since the list also returns those added in claude.ai. Mark any read-only entries, because the API can't update or delete them and the plan can't depend on doing so.

**Phase 2: assess risk.** For each channel, check whether its environment, the sandbox Claude works in, already allows the host. Where it does, the new allow entry can take access away, for instance by refusing `POST` requests or breaking client certificates. Ask each channel's owner which methods and ports Claude uses on that host, and list them in the entry's match fields so they keep working.

**Phase 3: create.** The key now needs `write:claude_tag`. Record the `apr_` ID of the new entry, which later calls use to identify it.

**Phase 4: attach.** Entries apply where their Bundle is attached. Attach the Bundle to each of the three channels, or to the workspace if the entry should apply at that level.